**Q: NanoDrop Eight and NanoDrop 8000 are separate parsers in the instrument-data-to-allotrope skill, right? I don't want to pick the wrong one.**

Yes, they are separate, with different file types. The skill, from the Bio-Research plugin in Anthropic's knowledge-work-plugins repository, lists the Thermo Fisher NanoDrop Eight as `THERMO_FISHER_NANODROP_EIGHT` for .tsv and .txt files, and the NanoDrop 8000 as `THERMO_FISHER_NANODROP_8000` for .csv files. These names are values of the `Vendor` enum in the allotropy library, which supplies the native parsers. The skill's UV-Vis spectrophotometry category has three more entries: Thermo Fisher NanoDrop One (`THERMO_FISHER_NANODROP_ONE`, .csv and .xlsx), Unchained Labs Lunatic (`UNCHAINED_LABS_LUNATIC`, .csv and .xlsx) and Thermo Fisher Genesys 30 (`THERMO_FISHER_GENESYS30`, .csv).